The managed `allowedMcpServers` and `deniedMcpServers` lists, an organization's allowlist and denylist of MCP servers, also reach servers that users add to Claude Desktop. From Claude Desktop v5.1231.0 onward, the default is to check `claude_desktop_config.json` servers and desktop extensions against both lists in local Code tab sessions. Chat and Cowork are not checked by default. Timing leaves one gap: when the lists are delivered as server-managed settings, a session started before Claude Desktop has fetched them can get servers the lists block.